**Q:** I assumed that a non-empty `deny_message` in the compliance feed means blocked users always see it. Is that right?

**A:** Not by itself. The `inference_hooks_config_updated` activity returned by the Claude Compliance API (`GET /v1/compliance/activities`) also has an optional `deny_message_enabled` field (boolean or null), which records whether the organization has the appended deny message turned on after the change.

When it is on, the error that users see after the organization's Inference hooks policy blocks a request gets extra text: the administrator-written message, or the built-in default if none is configured. When it is off, no text is appended. Users also get no appended text when the administrator-written message is empty, even with the setting on. Read both fields together to know what users saw.